# Worked example: a pings-only stream in a Claude apps gateway session

A developer uses Claude Code in a Claude apps gateway session with default timeouts. Response headers arrive, and then the stream carries nothing except the gateway's keep-alive pings, one every 15 seconds. How long does Claude Code wait?

Claude Code has four independent timers that make a dead connection fail rather than hang: the first-byte deadline, the event-level watchdog, the byte-level watchdog, and the body idle timeout. Three of them look only at headers or bytes.

**First-byte deadline.** It concerns missing response headers, which have already arrived. It's also opt-in for this kind of session.

**Byte-level watchdog.** It aborts only when the wire is completely silent, and server-sent event (SSE) keep-alive pings count as traffic. Its default in a Claude apps gateway session is 300 seconds, compared with 180 seconds on the direct Anthropic API. A ping every 15 seconds never lets it expire.

**Body idle timeout.** Its trigger is likewise that no bytes arrive, which isn't the case here.

**Event-level watchdog.** This timer runs on all providers and aborts when no response events parse, by default after 300 seconds. On connections where the byte-level watchdog runs, other than Amazon Bedrock, incoming bytes such as pings reset it too. That allowance is limited while no event parses: about five minutes if bytes come at least every 10 seconds, and about 7.5 minutes on this gateway's 15-second pings.

**Result.** The pings reset the event-level watchdog for roughly 7.5 minutes. Adding the 300-second default, which is 5 minutes, the stream ends about 12.5 minutes in.